Going over the web fetch limit in the Claude API shows up in one of two ways, depending on where the call originated. If Claude made too many fetches from inside code execution, the run itself terminates with an error. If Claude invoked the tool directly, the `web_fetch_tool_result` comes back as an error whose code is `max_uses_exceeded`. The limit in both cases is the number set in the tool's `max_uses` field.